**Q: My understanding is that Dust only uses MCP to call outside tools. Correct?**

Not quite, because Dust operates on both sides. The Model Context Protocol (MCP) is the open standard Anthropic created for connecting models to tools, and Dust, the AI agent platform, adopted it as both client and server. In the client role, Dust's agents reach any compatible tool through one standard interface, so they can create an issue, update a CRM record or query a database without a custom integration built for each. In the server role, Dust exposes its own agents and context to other MCP-aware systems. Anthropic's case study describes this wiring as what makes Dust the orchestration layer between Claude and a company's tools.